# Code review: a script that prepares an Azure Key Vault key for Claude CMEK

The submitted Azure CLI script readies an existing key, tagged `env=prod`, for use as a customer-managed encryption key (CMEK) with Claude Platform or Claude Enterprise.

```bash
az keyvault key set-attributes \
  --vault-name <your-vault-name> \
  --name <your-key-name> \
  --ops wrapKey unwrapKey \
  --tags anthropic-org-<ORGANIZATION_UUID>=true

VAULT_ID=$(az keyvault show --name <your-vault-name> --query id -o tsv)

az role assignment create \
  --role "Key Vault Crypto Service Encryption User" \
  --assignee-object-id 8635ae1a-3e5d-44e8-a4ed-e0f614466f87 \
  --assignee-principal-type ServicePrincipal \
  --scope "${VAULT_ID}"
```

**Correct parts.** `set-attributes` is the right command for a key that already exists: it adds the organization tag and restricts the key to `wrapKey` and `unwrapKey`. The role name and principal type are right, and the author knew that a reused key still needs the role assignment.

**Lost tag.** The `--tags` list replaces whatever the current version has, so `env=prod` disappears. List it next to the organization tag: `--tags anthropic-org-<ORGANIZATION_UUID>=true env=prod`.

**Wrong assignee.** The value passed is the client ID of Anthropic's application. `--assignee-object-id` takes the service principal's `id`. The script never creates that principal, and the step is required even for an existing key. Run `az ad sp create --id 8635ae1a-3e5d-44e8-a4ed-e0f614466f87` and use the `id` in its output. When the principal is already present, `az ad sp show --id 8635ae1a-3e5d-44e8-a4ed-e0f614466f87 --query id -o tsv` returns it.

**Scope too wide.** `${VAULT_ID}` names the entire vault. The assignment belongs on the key, written as `--scope "${VAULT_ID}/keys/<your-key-name>"`.